Maintainers of an open-source chat client keep recorded conversations in their repository so contributors can replay them against the Claude API. The newest recordings came from Claude Haiku 5.5 and include its thinking blocks, the parts of a response that the model's thinking produces. Each contributor replays with an unrelated personal account.

This setup runs into a restriction. Claude Haiku 5.5 supports adaptive thinking, in which the model decides how much to think and the `effort` parameter steers the depth. Its thinking blocks are tied to their origin: they work only in the account that produced them, or in an account linked to that one.

Blocks recorded under a maintainer's account therefore won't work for outside contributors. Each contributor can generate fresh recordings from their own account, or replays can run under the account that made the originals.